**Release upgrade plus `v1beta1` move on older GKE clusters**

The move to Agent Sandbox `v1beta1` shifts self-hosted Claude Managed Agents sandboxes off the `v1alpha1` API. When an upgrade of the product's release is also on the schedule and the Google Kubernetes Engine (GKE) cluster is earlier than 1.36.3-gke.1767000, the move goes second. Finish the release upgrade, become sure that the new release is staying, and then begin the move. Clusters on 1.36.3-gke.1767000 or later follow a different order.